**Q: What does "fanning out" mean in Claude Managed Agents workflows, and how does output get from the early agents to the later ones?**

Fanning out means that the workflow program runs many agents at the same time. A workflow, in Claude Managed Agents (beta), is a program that an agent writes to coordinate other agents. For instance, three agents could read contracts simultaneously in a first phase.

Each agent returns its result to the program, and the program can pass that result to another agent, such as one in a second phase that reconciles the three sets of findings. The run's agents also work with the same files, which live in the session's sandbox.